**Q: How do I get Claude Code to honor the plugin settings in a folder I pass with `--add-dir`?**

Save trust for that folder. Start a Claude Code session in the directory and accept the workspace trust dialog. If no dialog appears, set the trust key yourself. On v2.1.319 or later, Claude Code skips the folder's `extraKnownMarketplaces` entries until you do, and in interactive terminal sessions it skips `enabledPlugins` entries set to `true` as well. The prompt from `--add-dir` doesn't count as saved trust.

Watch for one exception: a directory inside a pull request worktree can be skipped even after you trust it. In that case, point `--add-dir` at the copy of the directory in your main checkout.